**I want my agent to keep going when the API says threads don't support a request. What recovery logic do you recommend?**

For a 400 `thread_unsupported_request` error from the Claude API's beta message threads, you have two options: remove the unsupported feature from the request, or send the full conversation without `thread`.

Read `error.details.unsupported` first, since it names the feature when it is present. Allow for two complications. A request that meets several unsupported conditions gets an error that names only one, so removing that feature may expose another. The API can also add new values to the list. When your code meets a value that it doesn't recognize, have it send the full conversation without `thread`.